At a video-streaming company, a developer has an agent that writes good codec-research briefs whenever he types a request. He wants it to run on a timer, which raises a question: with nobody at the keyboard, who tells it what to do?

In a Claude Managed Agents deployment, `initial_events` supplies that opening request. The Field monitor quickstart's weekly deployment fills this list with one event of `type: user.message`, whose `content` is a list holding a `type: text` block:

```yaml
initial_events:
  - type: user.message
    content:
      - type: text
        text: |-
          Run your scan for the past 7 days and write this week's digest.
```

The standing instructions on how to search, cluster and publish stay in the agent definition, and this message gives the specific task. He can put the request that he normally types into the `text` value of his own deployment.